Consider Support tools attached twice: once to a support channel in Slack and once to that channel's workspace. Removing the channel attachment does not cut Claude off, because the workspace attachment still provides the access. A second gap is that running sessions might keep the plugins and instructions. Support tools here is a Claude Tag Bundle, a named set of access, and each attachment is a Bundle target. The detach operation of the Claude Tag API (beta, limited to Claude Enterprise organizations) deletes a single Bundle target per request.